An overnight job at a market research firm has an agent compile competitor summaries. Some turns stop with `tool_use_limit_reached_error`, so the developer writes a loop that nudges the agent onward every time the error appears.

The nudge itself is correct. In self-hosted Claude Managed Agents, sending a `user.message` is how a session continues after a turn ends with `tool_use_limit_reached_error`.

The risk lies in automating it. When a client sends that message by itself, the session can spend an unlimited amount unless a session budget is set. The developer should therefore set one along with the loop. The budget's amount is expressed in cents, so "500" means $5.